An operations engineer maintains an internal tool that Claude calls from Claude Desktop. Users reported odd results, and she wanted to see in her telemetry collector what was actually passed to the tool and what came back, instead of asking for screenshots.

Her company's third-party (3P) deployment could use `otlpContentCapture`, a managed setting added in Claude Desktop v1.15962.0 (2026-06-25). It let admins opt in to sending specific categories of content to their OTLP collector, the server that receives the app's telemetry. The categories were user prompts, assistant responses, tool inputs, tool outputs, and raw API request/response bodies.

Two points mattered. The setting was an opt-in made by an admin, and the content was sent unredacted. Because the opt-in was by category, she asked the admin for tool inputs and tool outputs only and left the other three out.